**Budgets and image coordinates on Claude Sonnet 5.6**

Higher counts for both text and image tokens are what to budget for when Messages API code goes to Claude Sonnet 5.6 from Claude Haiku 4.5, Sonnet 4, Sonnet 4.5, or Sonnet 4.6. Those migrations should also revise any logic that rescales image coordinates. To see the effect on your own workload, take a few complete requests and check their counts on the old and new models. This token usage comparison is a step for all starting models.